content-case-study-writer is an Agent Skill in the Content Writer Skills - Automations.app plugin for Claude. Its job is to draft customer stories that are backed by evidence. According to the plugin's Claude marketplace listing, these drafts include permission-aware quotes, a before/after scope, attribution, and limitations that are stated transparently.